Consider a Claude Platform workspace with customer-owned storage whose customer-managed key (CMEK) has stopped working while the bucket's key is untouched. Part of the bucket's content is now beyond Anthropic's ability to decrypt, and no state of the bucket's key changes that. The reason is the order of encryption: Anthropic applied the CMEK, the key attached to the workspace, ahead of writing the content to the bucket. The data type handled in this way is Sealed Safety Data.